**How a Get Agent request names its agent**

To tell the Claude API which Managed Agents agent to fetch, a caller places the agent's unique identifier directly in the URL path, after `/v1/agents/`. Such an identifier is a string in the style of `agent_011CZkYpogX7uDKUyvBTophP`. On the beta Get Agent endpoint this value is the path parameter named `agent_id`, and the endpoint has no other path parameter.

```
GET /v1/agents/{agent_id}
```